Input tokens are the billing category for results from Claude's web search tool, and the charge is not limited to the moment a result first arrives. Results count as input tokens while Claude keeps searching inside the same turn. They count again in later turns of the conversation. On the Claude API, these token costs are separate from the fee of $10 USD per 1,000 searches and are charged alongside it.